A wallet address will not identify a vendor or customer in QuickBooks Online, Xero or NetSuite, since those ERPs identify contacts by internal IDs. For that reason, the `tres-invoice-bill-matching` skill in the TRES Finance plugin for Claude Code forbids matching a transaction's on-chain recipient address to an ERP contact. Some contact labels happen to resemble the vendor's name, but the TRES schema offers no "resembles" filter. The skill's way to narrow by a user-supplied name is therefore the `freeText` filter, preferred over the `vendor` and `customer` fields.